# Troubleshooting: Claude's Answer to My Prompt Isn't Helpful

**Symptom.** You sent Claude a prompt, and the reply doesn't give you what you needed.

**Where to look first.** Reread your instructions. Clear, specific instructions are what Claude works best with, so sharpening a vague prompt is a direct way to improve the result. The three checks below help you find what to change.

**Check 1: Would a stranger understand the prompt?** Pretend that you are handing the same instructions to a person who has no background knowledge of what you are asking. Note each place where that person would have to stop and ask a question. If you wrote "draft the update for Thursday," the stranger would not know which project the update covers, who reads it, or what happened this week. Add those details to the prompt.

**Check 2: Is the request complex?** A complex request should be broken down into substeps. "Plan our team offsite" can become three of them: propose an agenda for one day, estimate the time needed for each session, and then write the invitation.

**Check 3: Have you told Claude what was wrong?** You can respond to an unhelpful answer with feedback, which can take three forms:

- **Follow-up instructions**, such as "Add a lunch break and end the day by 4 p.m."
- **Clarifications**, such as "By 'team' I meant the eight designers, not the whole company."
- **A request to rewrite the answer**, such as "Rewrite the invitation in four sentences."

Pick the form that matches the problem you see in the reply, and make the feedback as clear and specific as the prompt should have been.